Two page types appear among the beta organization list methods of the Anthropic Go SDK. Listing service accounts, a service account's workspaces or external storage yields a `*pagination.PageCursor`, from the `List` methods of `ServiceAccounts`, `ServiceAccounts.Workspaces` and `ExternalStorage`. Listing organization invites with GET /v1/organizations/invites yields a `*pagination.Page[anthropic.BetaOrganizationInvite]`, and the method that returns it is `client.Beta.Organization.Invites.List`. Here `client` is the SDK client and `ctx` is a `context.Context`.

```go
// query is an anthropic.BetaOrganizationInviteListParams
var invites *pagination.Page[anthropic.BetaOrganizationInvite]
invites, err := client.Beta.Organization.Invites.List(ctx, query)
```